Tasks differ in how easily they break and in how much they vary from case to case. A database migration that must run in exact sequence calls for exact instructions, while a code review, where context determines the best approach, needs only general direction. Fitting the specificity of instructions to the task in this way is called setting the appropriate degree of freedom for an Agent Skill, and the choice for Claude's instructions is among high, medium and low.